Lucía, a DevOps engineer at a small game studio on Claude's Team plan, has ten minutes before a launch meeting. She wants Claude ready for tonight's incidents in Slack and needs to know the least she has to fill in.

Claude Tag on-call, available on the Team and Enterprise plans, is set up at `claude.ai/oncall`. The page opens on setup cards for the organization's shared on-call. The cards cover what Claude needs for incident work, such as connecting monitoring and alerting tools, granting repositories, and picking the Slack channels Claude works in.

Only one step is required: adding a Slack channel or a channel-name prefix. After that, Lucía clicks the **Done** button at the top of the page to leave setup. On the Team plan, a change affecting the whole organization saves only if her account has permission to make it.